**Q: Users stare at an empty "thinking" panel, then the whole summary shows up late. This began with Claude Opus 5.6. Did I break streaming?**

Probably not. On Claude Opus 5.6, each thinking summary arrives only after the reasoning ends, so a panel fed by streamed summaries has nothing to display in the meantime. This is a change from Claude Opus 5.5, 5, 4.8, 4.7, 4.6, 4.5 and 4.1, and from Claude Sonnet 5.5 and Claude Sonnet 5.

You have two options for the interface: show progress some other way, or replace the summaries with thinking titles, which are in beta. Separately, raise your timeout if requests go through LiteLLM or a client that waits for text.